The Zoom plugin's guide to raw video in the Linux Zoom Video SDK gives three recommendations for handling YUV frames, sorted by kind of application. Simple apps should use libyuv, a library that converts YUV to RGB. Cross-platform apps should pair Qt with libyuv. Performance-critical apps should use SDL2 or OpenGL. The Zoom plugin is a partner-built Claude plugin in Anthropic's knowledge-work-plugins repository.